**I added auth headers to a GitHub-sourced plugin entry in our Claude Code marketplace and nothing changed. Am I missing something?**

In a `marketplace.json` plugin entry, `headers` and `headersHelper` work only with `archive` sources. On a `github` entry or any other non-archive source they do nothing, and `claude plugin validate` warns that they `only apply to "archive" sources; they have no effect on this entry.`

If you do use an `archive` entry with `headersHelper`, two more checks apply. The entry must set `"strict": false`, or you get the Error `Plugin "x" sets headersHelper but is not "strict": false`. Leaving out a `source.sha256` pin produces the Warning `Plugin "x" fetches its archive with a headersHelper but sets no sha256 pin`.